Declaring `{"type": "computer_toolset_20260801"}` in a Claude API request gives Claude desktop tools, but no desktop comes with it. The developer must supply something to render a screen (a virtual display), a graphical interface on it (a desktop environment), programs to use (applications), code that performs each requested action (tool implementations) and a program that relays actions and results (an agent loop). These five pieces belong to an isolated setup where Claude can safely interact with applications and the web. Together they form the sandboxed computing environment that the computer use tool requires.